# Worked Example: Fixing a Bug with Claude, Test First

An engineer has a bug in a status endpoint and wants Claude to fix it. She follows the test-first sequence from Claude Academy's AI-native SDLC playbook.

**Reproduce.** Her first request is not for a fix. She asks Claude to reproduce the bug as a test in `test_status.py`, run it, and confirm that it fails for the reason she expects.

**Commit.** With the failure confirmed, she commits the test.

**Lock the test.** An agent that is fixing code must not be able to weaken the check on that code. Her team has a hook that blocks edits to test files during a fix task, and it enforces the restriction here. A team without that hook has an alternative: check the diff in review and reject any change that touches a test.

**Ask for the fix.** Only now does she ask Claude to make the test pass without editing it. She states a quantifiable target, so that Claude can check the work without asking her:

```text
All tests in test_status.py pass
```

A target such as "the endpoint returns 200 with the new field" would serve the same purpose on a task that adds a field.

**Collect the evidence.** Claude changes the code, runs `make test`, and pastes the literal output. That output comes from the toolchain, and it is logged in the session transcript and in the pull request's check run, where the reviewer and any later auditor can both see it.

**Approve.** The code owner who reviews the pull request approves the change and can concentrate on intent and risk, since the mechanical evidence is already attached. The committed test carries the proof that the bug is gone, because it existed before the fix and the agent could not rewrite it.